A review request for the **Continue with Claude** dialog box (beta) fails when it's sent from any Claude Console workspace other than the organization's default, so change workspaces first. Next, open the OAuth app's **Settings** tab and click **Submit for review** under **Connectors**. Choose connectors whose servers use that app's client ID, with a limit of 10, and confirm with **Submit for review** in the dialog box titled **Submit connectors for review**.